Nonclinical Studies, part C4 of the Drug Background in the clinical-trial-protocol skill from Anthropic's healthcare plugin, covers three areas. Preclinical efficacy includes in vitro studies, animal models and dose-response. Preclinical safety and toxicology includes acute and chronic toxicity, carcinogenicity and genotoxicity, reproductive toxicity and the NOAEL (no observed adverse effect level). Translation to humans is handled through a human equivalent dose calculation and a rationale for the starting dose.